**Got a 400 while listing skill versions. Where do I look to find out which error it was?**

Check `error.details.error_code` in the response body. The Claude API's beta List Skill Versions endpoint, `GET /v1/skills/{skill_id}/versions`, has two listed error codes: `claude_code_key_creator_not_member` and `organization_on_hold`. Both arrive with HTTP status 400, so the status alone cannot tell them apart, and your handler needs to read the code from that field. These two are not the only possible failures. Like any method in the Claude API, this endpoint can also return the general HTTP errors, so include a fallback branch for responses that carry neither code.